How do you make sure a person lands in the right Claude Enterprise groups as soon as they accept an invitation? Calling `POST /v1/organizations/rbac_groups/{rbac_group_id}/members` ahead of time will not work, since the Admin API returns 404 until the user belongs to one of the enterprise's organizations. Name the groups on the invite itself through `rbac_group_ids`, using a key with both `write:members` and `write:rbac_groups`. Organizations with JIT or SCIM provisioning cannot create invites through the API. In the Python SDK:

```python
import anthropic

client = anthropic.Anthropic()

invite = client.organization.invites.create(
    email="jane@example.com",
    role="user",
    rbac_group_ids=["rbac_group_01UvWxYzAbCdEfGhIjKlMn"],
)
print(invite.status)
```